**Finding out whether a Claude model is restricted**

Certain Claude models can be reached only by way of a limited access program, the Cyber Verification Program being one example. An admin preparing to move a Claude Enterprise organization to Claude Desktop on a cloud provider has two things to look up: whether a model the organization uses is restricted, and which platforms offer it. Platform availability appears on each model's page, and the restricted models themselves are listed on the Covered Models page.